Hana runs customer care for a small online stationery shop. She has found the plugin that links her Zendesk help desk to Claude and is about to add it, but she wonders whether something must be switched on in Zendesk as well.

It must. The plugin is Zendesk MCP Bridge, which brings live Zendesk Support workflows into Claude, and its marketplace listing sets one condition: to use the plugin, enroll in the Zendesk Bridge Open EAP. The enrollment happens on the Zendesk side, along this path:

```
Zendesk Admin Center > AI > External AI
```

So Hana has two things to do. She enrolls in the Zendesk Bridge Open EAP through Admin Center, and she chooses Add to Claude on the plugin's page. An announcement is linked from the listing at https://support.zendesk.com/hc/en-us/articles/11485591370650.